How active is RSV in a given state, and how common is diabetes in a given county? Questions like these, along with ones about flu, COVID, measles and obesity, fall within the scope of one plugin in the Claude marketplace. That plugin also takes questions on childhood vaccination coverage and on injury trends for overdose, firearm and heat illness, across US states and counties. Its name is PopHIVE, and it supplies harmonized surveillance data from the Yale School of Public Health.